**My backend needs to update a ticket whenever a Claude Managed Agents session changes status. What do I have to stand up to hear about it?**

An HTTPS endpoint. Webhooks in Claude Managed Agents send notifications to your HTTPS endpoint when events happen in your Managed Agents resources, and a change in a session's status is one such event.

Your ticket flow then runs in this order: the session's status changes, a notification reaches your endpoint, and your handler updates the ticket. Session status is an example and not the whole scope, since webhooks concern events across your Managed Agents resources.